A data journalist named Esi has a Java tool that asks Claude to pull figures from public web pages and then run calculations on them. She wants the newer dated versions of both tools, yet her SDK, version 2.40.0, offers support for neither.

The Anthropic Java SDK added them in separate releases. Support for the `code_execution_20260120` tool came in version 2.42.0 on 2026-06-18. Support for the 20260318 version of web fetch came in version 2.45.0 on 2026-06-29.

The digits in a tool's name identify the tool version and differ from the date the SDK picked it up, which explains why a build from early June lacks both. Esi needs 2.42.0 for the code execution tool alone. Her workflow fetches pages as well, so 2.45.0 or later is the right choice.